Marguerite owns a bakery, pays for a mid-level design plan, and asks Claude to make a new post based on her usual weekend-special layout. The canva-creator skill in Anthropic's small-business plugin notes in its Canva API reference that Pro and Teams users have no direct "copy template" endpoint, so it prescribes a workaround in three steps.

First, Claude lists designs by name:

```
GET /designs?ownership=any&query={template name}
```

Second, it shows her the top 3 results and gets her confirmation. Third, it calls `POST /designs` with `asset_type` to create a blank design of the right dimensions, and then describes what she needs to update manually in Canva. The result is a correctly sized blank design with instructions for the manual edits, not a duplicate of her layout.